**`MessageParam` in the Claude API Go SDK v2**

`MessageParam` was one struct with `Role` and `Content` fields in v1. In v2 (API version `2026-10-21`) it is a union: `OfUser` holds a `*UserMessageParam`, `OfAssistant` an `*AssistantMessageParam`, and `OfSystem` a `*SystemMessageParam`. `BetaMessageParam` changes in the same way. Struct literals leave `Role` out, since each type marshals its own.

```go
// Before
anthropic.MessageParam{
	Role:    anthropic.MessageParamRoleAssistant,
	Content: blocks,
}

// After
anthropic.MessageParam{OfAssistant: &anthropic.AssistantMessageParam{
	Content: blocks,
}}
```